**Q: Custom tools in Claude Managed Agents run in my own Ruby code, so I assumed I execute them as soon as the event arrives. And if one is denied, do I send back an error result?**

Both assumptions need adjusting. When an `agent.custom_tool_use` event arrives on the session stream, read its `evaluated_permission` before you execute anything. A value of `ask` means that the call must be confirmed first, and the tool may run only after that. A value of `deny` means that you leave the call alone entirely: don't run the tool, and don't answer it, not even with an error message. For a call that you do run, report the output through `client.beta.sessions.events.send_` as a `user.custom_tool_result` event whose `custom_tool_use_id` is the calling event's id.